The `@` character, placed after the host in a URL, is a startup blocker for self-hosted Claude Managed Agents upgraded from 0.16.0 or earlier. The fix differs by setting. In the server's `ANTHROPIC_BASE_URL`, its AWS endpoint, or a credential profile's `base_url`, write the character as `%40`. For an `issuer_url`, ask your identity provider for an address that doesn't contain one. The server doesn't start until each of these is corrected.